The `rfq-to-quote` skill in Claude for Manufacturing has four approval gates, each belonging to the estimator. At Gate 1 the estimator sends the drafted questions to the customer. At Gate 2 the estimator confirms the bid/no-bid recommendation, and at Gate 3 the design. The fourth gate is the release of the quote. The skill is written so that nothing reaches a customer without the estimator releasing it.